A product manager's agent handled routine clicks well enough, but she wondered whether it could get strategic input from a stronger model partway through a tricky task.

Anthropic's computer-use-best-practices quickstart, in the claude-quickstarts repository, has an experimental advisor tool for this. It lets the executor model, the one doing the work, consult a more capable advisor model (Opus by default) for strategic guidance mid-generation. It is off by default. She can enable it in `config.toml`:

```toml
enable_advisor_tool = true
```

or with an environment variable:

```bash
CU_ENABLE_ADVISOR_TOOL=true
```

The README states that this is not a general recommendation. It suggests trying the tool on one's own workload to see whether the quality gain justifies the extra cost and latency. The advisor is also a first-party-only beta feature, so enabling it with Vertex or Bedrock raises a `ValueError` at startup.